# Planning a model or configuration switch in a compacted Claude conversation

A support bot runs on `claude-sonnet-5-5` with on-demand compaction and wants to escalate hard cases to `claude-opus-5-5`, with a different `system` prompt. Both models are supported for compaction with preserved thinking, along with `claude-sonnet-5-6`, `claude-opus-5-6`, `claude-haiku-5-5`, `claude-mythos-5-1`, `claude-mythos-5-2`, `claude-fable-5-1` and `claude-fable-5-2`. The feature uses the beta header `compact-2026-09-04` and is in beta on the Claude API, Microsoft Foundry, Amazon Bedrock, Claude Platform on AWS and Claude Models on Google Cloud (Google managed).

**What survives the switch.** The compaction block, which holds the summary, is still accepted on a request with new `system`, new `tools`, or another model that supports on-demand compaction.

**What may not.** Thinking blocks in kept turns, the turns after the block, can be invalidated by any of those changes. An accepted block therefore proves little: a violated condition shows up in the kept thinking, on the first later request that sends it.

**Safe order for `system` and `tools`.** Compact the entire conversation first, leaving no kept turns, and introduce the new values on the following request. Putting them on the compaction request is a mistake, because that request runs the prefix check (the comparison of thinking blocks against their originating conversation) on the thinking it carries and can fail. `prefix_mismatch_behavior` determines the outcome in that case.

**Choosing the summarizing model.** If turns will be kept, each compaction request issued since a thinking block was produced must have run on a model with preserved thinking. One compaction on another kind of model breaks the condition even when later ones comply. Compactions that predate the thinking block are not counted. Sending compaction to whichever model serves the conversation is one way to comply.